**Q: Desktop extensions: is `desktop_extension_unblocked` the same as being put on our allowlist?**

A: They refer to two different lists. The Compliance API activity feed (`GET /v1/compliance/activities`) separates an organization's allowlist from the global blocklist, with one pair of types for each:

- Organization allowlist: `desktop_extension_allowlisted` when an extension is added, `desktop_extension_removed_from_allowlist` when it is taken off.
- Global blocklist: `desktop_extension_blocklisted` when an extension is added, `desktop_extension_unblocked` when it is taken off.

So `desktop_extension_unblocked` tells you that a desktop extension left the global blocklist. An addition to your organization's allowlist is reported as `desktop_extension_allowlisted`. Filter `activity_types[]` on the pair that matches the list you want to follow.